Someone who keeps data assets in an Atlan catalog may want to search them, explore them, govern them or manage them from inside Claude Code, using ordinary sentences as the interface. The Claude plugin marketplace lists a data catalog plugin for that purpose. It links Claude Code to the user's catalog and turns natural language requests into catalog work, and it carries the same name as the catalog: Atlan.